**A screening run in order, under the hiring-screener skill**

The hiring-screener skill in Anthropic's small-business plugin ties several of its instructions to particular moments in a screening. Arranged in sequence, they look like this.

**Before any resume is opened.** Claude checks whether the job post came with a scoring rubric, the named criteria that candidates are measured against. If it did not, Claude is to say so and offer to build one. The skill's sample wording is "Ten minutes to build one and every score afterward is defensible." Without it, the skill holds, scoring rests on impressions.

**Before scoring.** Names, schools and formatting are stripped out, so that the work each person describes is compared against the criteria.

**Once the ranking is done.** Identity comes back only at this point. The ranking goes to the owner as a ranking, never as a verdict like "Marcus is your hire." The owner knows things no resume carries: a reference they trust, how someone fits the crew, what happened in the room.

**In the same pass as the invites.** Replies to every candidate are drafted together; in the skill's example that means all 40, not just the three invited. The skill says a two-week no-reply costs more goodwill than any decline, and declines should go out as soon as the decision is real rather than when the role closes.

**Before anything is sent.** Claude waits for the owner's yes. A rejection delivered to someone meant for an interview cannot be recalled, so the batch is shown grouped by type, which makes approving forty messages one decision that still belongs to the owner.